Among the security products on the Claude Marketplace is an AI-native cybersecurity platform that runs on Claude and acts as an agentic security analyst. It comes from CrowdStrike, and it brings agentic capabilities to the Falcon platform as a whole. The name of this product is Charlotte AI, written in full as CrowdStrike® Charlotte AI™.